Every agent run should carry the best available context for the job at hand: that is the outcome Block was aiming for as of October 2026. Getting there means documenting all the lessons learned by people working with AI and placing them in a shared system that benefits everyone. Bradley Axen, who leads AI capabilities at Block, set out this goal when he spoke with Anthropic.